Aiyana built an agent on the Claude API that sorts maintenance requests for a property management firm. It works, but her manager asks what each finished request costs and whether that figure can go down. She has a monthly total and no way to show an improvement.

A method for this is the subject of the second before-and-after cost comparison in "Tokenomics on AWS: Control and optimize your Claude spend," a webinar from Anthropic and AWS scheduled for October 21, 2026. It is aimed at builders on the Claude API and follows three steps. The builder first measures cost per completed task for an existing agent. Next, the builder uses Claude Code to find and apply savings in the API application. The last step is to measure again and compare the results. For Aiyana's agent, a completed task would be one sorted request, measured before and after the changes.